"Your rules for interaction are:" is the line that introduces explicit behavioral rules in the AcmeBot example, a role prompt for an enterprise chatbot built on Claude. Three rules follow it in the user turn:

```text
Your rules for interaction are:
    - Always reference AcmeTechCo standards or industry best practices
    - If unsure, ask for clarification before proceeding
    - Never disclose confidential AcmeTechCo information.
```

The first sets a standing habit for answers, the second says what to do under uncertainty, and the third is a prohibition. AcmeTechCo is the company that the AcmeBot persona serves.